**An Opus advisor stops working after the executor changes**

Pairing a Claude Fable 5 executor with Claude Opus 5.5 or Claude Fable 5 as its advisor is allowed. Swap only the executor to Claude Fable 5.2, and the API answers with a 400 error. The cause is a restriction in the beta advisor tool: Claude Fable 5.2 and Claude Mythos 5.2 executors each need one of those same two models advising them. The fix is to set the advisor's `model` to `claude-fable-5-2` or `claude-mythos-5-2` at the moment the executor moves.